A sales rep tells Andre, who supports the sales team's systems, that Claude failed to connect to their CRM tool server "twenty times today." Andre built a dashboard that counts failures, and it shows one.

His count comes from the Claude Compliance API activity `mcp_server_managed_auth_token_exchanged`, which reports the outcome when a user attempts to obtain an access token for an MCP server through enterprise managed authorization (auto-connect). It is not a complete tally of attempts. Repeated failures with the same cause may be reported once until the cause changes. Requests refused before a token exchange is attempted are not reported at all, with two exceptions under `error_type`: `connector_scope_not_granted` and `identity_assertion_refused`.

Andre should read the event for the failure's cause rather than its frequency.

```http
GET /v1/compliance/activities?activity_types[]=mcp_server_managed_auth_token_exchanged
```